A dog trainer has an idea for a booking app but has never programmed and doesn't want to set up anything on her laptop. Which tools would let her build it?

Anthropic's "Powered by Claude" directory, a curated list of businesses that use Claude, includes three app-building platforms under Coding tools. Replit's listing says anyone, technical or non-technical, can build and deploy full-stack apps directly from the browser without any installation, setup or configuration. Rork lets users build a real mobile app using plain English and, according to its listing, publish to the App Store in three clicks. Lovable is an AI-powered development platform that helps teams build and deploy applications faster with code generation and automated workflows.

Replit answers her wish to avoid setup, and Rork fits if she wants a phone app in the App Store.